Picking up implementation days after designing a prototype in Claude Code means getting back to the original session. Open the Claude Design prototype from Artifacts, then use the button beside Share, which reopens the session where the design was made. If you haven't left yet, none of that is needed; ask Claude to build the prototype right in the current session. This applies to designs that were started in Claude Code.